# Worked example: an afternoon between the Claude Code CLI and the web

Maya runs Claude Code 2.0.49 (November 21, 2025) in her terminal and wants to offload a slow chore while she continues with a feature.

**Editing the prompt.** She deletes a phrase from her draft, then wants it back. She presses ctrl-y, the readline-style shortcut for pasting deleted text that version 2.0.49 added.

**Handing off the chore.** She begins the message with `&`:

```text
& Rename the old helper functions and update their callers
```

Since version 2.0.45 (November 18, 2025), a leading `&` has sent the message to Claude Code on the web as a background task.

**Returning to yesterday's session.** Her feature work sits in an earlier session. On the session resume screen she filters by the current branch and then searches. Both aids came with version 2.0.27 (October 24, 2025), the release that also redesigned the UI for permission prompts.

**Collecting the web work.** Later she teleports the web session, which moves it from the web to the CLI. She does not have to set the upstream branch by hand, because version 2.0.41 (November 14, 2025) made teleporting from the web do so automatically. That version also expanded the safe git commands that run without approval.

Had Maya been on 2.0.43, she would have had the resume filters and the automatic upstream branch, but neither the `&` prefix nor ctrl-y.